Which tools can stay in a Claude API request that is being measured before it is sent? Client tools can, and so can one server tool, although its count is partial and extends only to the executor's first sampling call. Leaving web fetch, tool search or another server tool in the request results in an error from `messages/count_tokens`, the token counting endpoint. The exception among server tools is the advisor tool.